**Moving from one matter to another in the product-legal plugin**

Changing which client engagement, or matter, is active in Anthropic's claude-for-legal product-legal plugin comes down to editing one line. Claude rewrites the `Active matter:` entry in the practice-level CLAUDE.md (the plugin's practice profile) to `Active matter: <slug>`, then displays a summary of that matter's `matter.md` so the user can check it is the intended one. Before the edit, Claude checks for `matters/<slug>/matter.md`; a missing file leads it to suggest creating the matter with `/product-legal:matter-workspace new <slug>`. These instructions belong to the matter-workspace skill's `switch` subcommand:

```
/product-legal:matter-workspace switch <slug>
```